**A settings toggle that breaks open chats**

A running-coach app on Claude Opus 5.6 lets athletes switch between miles and kilometers at any moment. The app rebuilds its system prompt whenever the toggle flips, and athletes who are mid-chat sometimes see the request fail with a 400 error.

The rebuild is the problem. On the Claude API, editing the system prompt of a Claude Opus 5.6 conversation that has already started can fail the prefix check, and that failure returns a 400 error.

The fix has two parts. For conversations that haven't begun, the app builds the system prompt with the athlete's current preference. For a conversation already underway, it leaves the system prompt exactly as it was and adds the new instruction, such as using kilometers from now on, in a new message.